**Worked Example: Looking Into a Slow API with Firetiger**

Suppose a developer hears that an API has become slow in production. The project is already onboarded to Firetiger, and the developer has the Firetiger plugin for Claude Code. That plugin, which appears in the Claude plugin marketplace, connects to Firetiger's platform, powered by MCP (Model Context Protocol). Its listing states that monitoring applications, investigating production issues and querying telemetry data all happen without leaving the editor, so both steps below take place in Claude Code.

**First, look at the data.** The developer runs:

```
/firetiger:query
```

This command uses SQL to query three kinds of telemetry: traces, logs and metrics. A request that fits the situation is the one the listing gives as its example, "show me the slowest API calls in the last hour." That request is aimed at finding which calls were slowest during the most recent hour.

**Second, look for the cause.** Assume the results show calls that take longer than they used to. That pattern is a latency regression, one of the three problem types that the listing names for the plugin's diagnosis command:

```
/firetiger:investigate
```

Running it starts a structured diagnosis session, which is meant to track the problem down systematically. The same command would apply if the symptom were an error spike or missing data, the other two cases named for it.

**What each step contributed.** `/firetiger:query` answered a specific question about the telemetry using SQL. `/firetiger:investigate` opened an organized session for diagnosing the regression that the query revealed.